An end date arriving, or an automatic ending, deletes nothing that an organization recorded about a security control on the Security posture page in claude.ai. The structured fields are kept, and the written answer, called the comment, is kept as well. Anthropic goes on storing both until a person clears the record or Anthropic removes them together with the organization. Even then, an error during clearing or replacing might leave the comment behind. These are the retention rules for Security posture attestations.